**Checking how a runner treated git's certificate variables**

To learn how a certificate variable was applied on a Claude Code self-hosted runner, read the runner's log. From v2.1.283, every session that uses Anthropic-managed git produces a warning covering three places: the runner's own git, the session's git and the lifecycle hooks. Its ending tells the operator whether a change is required. Look for a `[runner:warn]` line starting `governed git: GIT_SSL_CAINFO is set` or `governed git: GIT_SSL_NO_VERIFY is set`, depending on which variable the runner's environment contains. This is part of self-hosted environments, a public beta for Team and Enterprise plans.